**After the API data is collected**

Having gathered workspaces, Slack channels and Bundle attachments (a Bundle is a named set of access), an auditor still has an incomplete picture, since the lists omit some access and some channels. Fill those gaps in claude.ai first. Then mark anything your policy prohibits, for instance a guest policy of `allow`, or Claude enabled in a channel that was never approved. These two tasks conclude an organization-wide audit with the Claude Tag API, a beta available only to Claude Enterprise organizations.